**What happens if the Claude API can't work out the size of an image I marked `"error"`?**

*Curious about the edge case. Does it give the image the benefit of the doubt and forward it to the model?*

It refuses the request. When an image block in a Messages request sets `"transformations": {"oversized_image": "error"}` and its dimensions can't be established, the API rejects it. The text differs from the usual resize rejection, which states the image's size and the largest size that fits. This one reports that the source dimensions could not be determined, so code that reads the target size from the message should expect a second wording. The overall guarantee stays intact: an image set to `"error"` never arrives at the model resized.